After a long lunch, the administrator for a library catalog vendor returns to a terminal where his Claude organization scripts had been working. Now each one gets a 401.

His scripts call the Admin API with an `org:admin` access token that he exported into `ANTHROPIC_AUTH_TOKEN` using the `ant` CLI. That token is short-lived, and nothing renews the copy held in the environment variable. The first remedy is to repeat the export, which fetches a new token if the old one has expired:

```bash
export ANTHROPIC_AUTH_TOKEN=$(ant auth print-credentials \
  --profile admin --access-token)
```

If the 401 responses continue, he signs in again with the very `ant auth login` command he used originally. That might be `ant auth login --profile admin --admin`, or the variant with `--scope "org:admin"`. He then runs the `export` command once more.